# Seven platforms, two groups: a study aid for Anthropic SDK tracing

The Anthropic SDK can emit OpenTelemetry spans for its requests, a feature called SDK tracing. It is supported on seven platforms, and they are easier to remember as a group of three and a group of four.

**The group of three lists two APIs.** Start from the Claude API, where SDK tracing is Available for the Messages API and for Managed Agents, each with all models. Two cloud offerings share that entry exactly:

- Claude Platform on AWS
- Claude Models on Google Cloud (Anthropic managed)

**The group of four lists one API.** SDK tracing is Available here for the Messages API with all models, and Managed Agents does not appear:

- Amazon Bedrock
- Amazon Bedrock (bedrock-runtime)
- Claude Models on Google Cloud (Google managed)
- Microsoft Foundry

**What the groups share.** The Messages API is in both, which makes it the only API for which SDK tracing is listed on all seven platforms. In Python on the Claude API, a Messages API request looks like this:

```python
client = Anthropic()

message = client.messages.create(
    model="claude-opus-5-6",
    max_tokens=1024,
    messages=[{"role": "user", "content": "Hello, Claude"}],
)
```

With a tracer provider registered before the first call, the SDK emits a span for this request.

**Memory cues.** Both names that contain "Bedrock" are in the group of four. The two Google Cloud offerings split on the word in parentheses: "Anthropic managed" goes with the Claude API, and "Google managed" goes with Bedrock and Foundry. Counting by vendor, AWS has three offerings with one in the group of three, Google Cloud has two with one in each group, and Microsoft has one in the group of four.